**Token usage and errors per model request in a Bedrock session**

Token usage for a single model request in a Claude Managed Agents session on Amazon Bedrock (beta) is reported at the moment the request completes, in the `model_usage` field. Whether the request ended in an error is reported alongside it in `is_error`, which is true, false or null. Both fields belong to the `span.model_request_end` event. To pair that event with the one marking when the agent initiated the request, match its `model_request_start_id` to the `id` of a `span.model_request_start` event.